For members of a Claude Enterprise organization to use MCP servers on the private network as custom connectors, something first has to run inside that network. Anthropic's changelog assigns this job to the organization's infrastructure team, which runs the tunnel software there. Members reach the servers as custom connectors after that step. This setup is how MCP tunnels work on Claude Enterprise.